An agent that works partly on the desktop and partly inside webpages can be given both kinds of control in a single Claude API request: the computer use toolset plus the browser use tool, which is meant for tasks that stay in webpages. Coordinates from one shouldn't be read in the other's frame, because the two toolsets run independently with separate coordinate frames. When Claude calls `key` or `screenshot`, the member name alone doesn't identify the toolset. The field that settles it is `toolset_name`, which reads `"computer"` for computer use calls.